# Code review: a shell step that fires a Claude Code scheduled task

The change under review adds a shell command that starts a Claude Code cloud scheduled task (formerly a routine) through its API trigger.

```bash
curl -X POST https://api.anthropic.com/v1/claude_code/routines/trig_01ABCDEFGHJKLMNOPQRSTUVW/fire \
  -H "Authorization: Bearer sk-ant-oat01-xxxxx" \
  -H "anthropic-beta: experimental-cc-routine-2026-04-01" \
  -H "anthropic-version: 2023-06-01" \
  -H "Content-Type: application/json" \
  -d '{"text": "Sentry alert SEN-4521 fired in prod. Stack trace attached."}'
```

**URL and `Authorization` line.** The method, headers and body have the right shape, but the task ID and token are still the sample placeholders. Substitute this task's own URL and token.

**`anthropic-beta` line.** The value is correct: `/fire` ships under `experimental-cc-routine-2026-04-01`. Please add a comment saying that the feature is in research preview, because request and response shapes, rate limits and token semantics may change. Breaking changes come behind new dated header versions, and the two most recent previous versions continue to work, which leaves time to migrate this step.

**Body line.** The author suggested adding orders to `text`, such as "then open a fix PR". Those orders belong in the saved prompt. The value reaches the task inside a `<routine-fire-payload>` block that labels it untrusted data and tells Claude not to follow instructions in it unless the task's own prompt says to. Testing with **Run now** in the web UI won't differ on this point, since text supplied there gets identical wrapping.

**Token handling.** Whoever has this bearer token can send `text` to the task. The wrapper exists so that text from a leaked token arrives labeled as untrusted data and not as direct instructions. Keep the real token somewhere secure, such as the alerting tool's secret store.